**`claude mcp add --scope project` and a `.mcp.json` with no `mcpServers` key**

`claude mcp add --scope project` adds an MCP server at project scope in Claude Code, working with the `.mcp.json` file. Claude Code 2.1.327 (November 17, 2026) changed how it handles one file layout: when `.mcp.json` lists its servers at the top level with no `mcpServers` key, the command stopped instead of overwriting the file.

```bash
claude mcp add --scope project
```